**Code Review: A Case-Set Check That Stops Too Early**

This pull request adds a Python audit script to an eval, a scored test suite for an application built on the Claude API. The eval has 600 cases, and the field names below are this project's own.

```python
import json
from collections import Counter

cases = [json.loads(line) for line in open("cases.jsonl")]
prompts = [c["prompt"] for c in cases]
print("cases:", len(cases))
print("exact duplicates:", len(prompts) - len(set(prompts)))
print("labels:", Counter(c["label"] for c in cases))
```

**Comment 1: keep the approach.** The harness and grader are code that we can read from start to finish, but 600 cases should not be read one by one. A case set this large is audited in three tiers: programmatic checks over everything, a close read of a stratified sample, and a per-case LLM auditor. This script is Tier 1.

**Comment 2: the report is incomplete.** It covers exact duplicates and label balance. Tier 1 also reports the near-duplicate rate, the distributions of prompt length and expected-answer length, schema validity, missing-field counts and obviously malformed rows. As written, `c["label"]` raises an exception on a row without that field, where it should count the row. The full version stays cheap and exhaustive, and it catches skew, duplicates, truncation and broken rows at any set size.

**Comment 3: the README is not evidence.** The PR description skips schema validation because the README says that every row was validated. An audit inspects the eval's actual code, config and data, so please check the rows themselves.

**Comment 4: add the handoff to Tier 2.** Have the script draw twenty to fifty cases for a close read with per-case checks. Stratify across `tags[0]` if the cases have it, and sample uniformly at random if they do not.